**What does `client.beta.files.download` hand back in TypeScript? I want to save a Managed Agents output under the name the agent gave it.**

It returns a response whose bytes you read with `arrayBuffer()`. Wrap those in a `Buffer` and write them with `fs.writeFileSync`. Change the naming plan, though: `f.filename` is untrusted and must not be used as a path. Build the local path from `f.id`, and print the filename only as a label. Here `f` is an entry from the session's `client.beta.files.list` result:

```typescript
import fs from "fs";

const outDir = `session_files/${session.id}`;
fs.mkdirSync(outDir, { recursive: true });

const resp = await client.beta.files.download(f.id);
const buffer = Buffer.from(await resp.arrayBuffer());
const outPath = `${outDir}/${f.id}`;
fs.writeFileSync(outPath, buffer);
console.log(`Saved ${f.filename} to ${outPath}`);
```

Each output ends up at `session_files/<session ID>/<file ID>`.